Keiko rehearses sales pitches aloud with Claude on her iPhone, on a Pro plan. She agreed earlier to let Anthropic use her voice data, and now a card sometimes shows up after a conversation. She'd rather not answer it every time.

That card is part of sharing voice recordings with Anthropic. It asks whether to share the conversation's audio recording and voice chat data: "Allow" shares it, and "No thanks" deletes it. The first time Keiko taps "Allow," she picks between two modes. "Always allow" shares eligible conversations automatically, which suits her. "Ask each time" keeps the decision one conversation at a time. She can switch between them later in Settings > Privacy. Sharing is currently available only in Claude for iOS and Android, on Free, Pro, Max, and Ultra plans.